Versions of skills and plugins added to a Claude Enterprise organization while scanning is disabled don't get scanned when it's enabled again, because re-enabling triggers no scan of them. During the disabled period, members are also able to use items that had been blocked by a scan. Both consequences follow from switching off skill and plugin security scanning, the check for signs of misuse.